**Q: Using message threads. A reply hit `schema_enforcement_failed`. How do I keep it out of the history?**

Start a new thread that doesn't include it. With message threads on Claude Platform, the failed response can stay in the thread, so ignoring it in your own code might not keep it out of the conversation. The stop reason itself comes from models later than Claude 5.5 and means that a structured outputs response didn't match your schema.

Streaming also differs on threads. If the stream has already sent part of a strict tool call, meaning a call to a tool with `strict: true`, it ends with an `error` event. Your stream handler should therefore expect that event as well as the stop reason.